The beta SDK tool runner, which executes tools automatically when Claude calls them, works with seven Opus models and four Sonnet models. The Opus IDs are `claude-opus-5-6`, `claude-opus-5-5`, `claude-opus-5`, `claude-opus-4-8`, `claude-opus-4-7`, `claude-opus-4-6`, and `claude-opus-4-5-20251101`. The Sonnet IDs are `claude-sonnet-5-6`, `claude-sonnet-5-5`, `claude-sonnet-5`, and `claude-sonnet-4-6`. Models from other Claude families are supported as well.